**Q: We use `admin.billing_group_tag` on our Claude apps gateway and have to go back to a version from before v2.1.327. If I delete the key, can I roll back right away?**

No, there is a waiting step in between. To roll a Claude apps gateway back to a version earlier than v2.1.327, work in this order:

1. Remove the `admin.billing_group_tag` key from the gateway configuration.
2. Redeploy the gateway.
3. Wait for the period set in `session.ttl_hours` to pass.
4. Roll back.

If you skip the wait, requests that still send a group can fail with a `400`. An affected developer keeps hitting that risk until their sign-in renews or they run `/login` in Claude Code.